To introduce the covered company visually, an initiating-coverage report uses an overview timeline (chart_05) and a key milestones timeline (chart_06), then charts of organizational structure (chart_07), product portfolio (chart_08) and customer segmentation (chart_09). Market size evolution, meaning total addressable market or TAM (chart_15), and a competitive positioning matrix (chart_16) complete the seven. The initiating-coverage skill in anthropics/financial-services files them under the heading Company 101.